`capability_access_all` is a blanket capability-access mode that can appear as the `action` of an RBAC Role Permission on an `organization` resource in the Claude API. It grants every product-feature entitlement with one exception: `inference_hooks_inspection`, which a role holds only through its own permission row. It also does not grant model-access entitlements. The value shows up in responses from the beta List RBAC Role Permissions endpoint, part of the RBAC Roles API that only Claude Enterprise organizations can use.